**Q: Endpoint for Claude Academy enrollments in the Admin API? And can I enroll people through it?**

The endpoint is:

```
GET /v1/organizations/academy/enrollments
```

You can't enroll people through it, because it is read-only. It returns enrollment records from Claude Academy to an eligible Claude Enterprise organization's own software, including each enrollment's status and completion date for current members in courses that count toward the organization. It does not create, change or remove enrollments. Calls to it use an Admin API key that the organization's primary owner creates with the `read:academy` permission.